The `auth.refuse_server_api_key` setting is `false` by default on a self-hosted Claude Managed Agents server. Changing it to `true` makes the server refuse the server API key on every route. That value needs at least one OpenID Connect issuer listed in `auth.issuers`. It also has a cost for operators: each admin CLI command that takes the server API key fails afterward. The setting has no environment variable, so it is edited in the YAML settings file, and the servers are restarted after the edit.